When breakout room data changes during a meeting, a Zoom Windows Meeting SDK app can be told what changed. An update to one room's info arrives as `onBOInfoUpdated(const zchar_t* strBOID)`, carrying that room's ID. A change in the room list triggers `OnBOListInfoUpdated()`, spelled with an uppercase O unlike its two siblings, and a change among unassigned users triggers `onUnAssignedUserUpdated()`. All three are overridden in a class that derives from `IBODataEvent`, named `BODataEventListener` in the Zoom plugin's breakout rooms example, which is attached to the `IBOData` object of the Data role.

```cpp
data->SetEvent(new BODataEventListener());
```